A bakery's weekend manager has a photo of a new cake for Instagram and a link to the order form for Facebook, and he asks how the words should differ. The `content-creation` skill, found in the marketing plugin of Anthropic's anthropics/knowledge-work-plugins repository, has separate advice for each. Instagram captions are visual-first, use storytelling hooks and have line breaks for readability, with hashtags placed in the first comment or at the end. For Facebook, the skill recommends a conversational tone and says that questions drive comments. It also says that shorter posts, under 80 characters, get more engagement for links. That last claim concerns link posts, which matches his order form, so the Facebook text stays brief while the Instagram caption can tell the cake's story.